A pipe bursts at a rental flat on Sunday morning, and Lena, the property manager, grabs her phone to draft a tenant notice with Claude. A screen reminds her that she set this time aside. She had marked Sunday mornings as quiet hours, an optional Claude control that adds light friction during windows reserved for something else. Opening Claude within such a window shows that reminder and leaves the decision to her. She can choose "Continue" to proceed, or she can come back later. For a flood, she taps "Continue" and writes the notice. Quiet hours are in beta on Free, Pro, Max, and Ultra plans. They are set on the web or Claude Desktop and also apply on Claude Mobile.